An architecture practice on Claude Enterprise already knows what each employee spent in September. The partners now ask which Claude product the money went to, person by person.

The existing Python script calls the legacy `client.beta.organization.analytics.user_cost_report.list(...)`, which puts `row.actor.user_id` and `row.amount` directly on each row. The Usage and Cost Analytics API (beta) can group by `actor`, the identity behind a request, together with `product`. Its fields move: dimensions are under `row.group` and the amount is under `row.cost`.

```python
client = anthropic.Anthropic()

rows = client.beta.organization.analytics.cost.list(
    starting_at="2026-09-01T00:00:00Z",
    ending_at="2026-10-01T00:00:00Z",
    actor_types=["user_actor"],
    group_by=["actor", "product"],
    limit=100,
)

for row in rows:
    actor = row.group.actor
    if actor is not None and actor.type == "user_actor":
        print(f"{actor.user_id} {row.group.product}: {row.cost.amount}")
```

The `actor_types` filter limits results to users, and the check confirms the type before `user_id` is read.